A reference librarian, Amara, gets requests such as "find every example of this," where one correct item is not enough. She asks how anyone scores an AI agent on completeness.

DeepsearchQA is a benchmark built for that case, and Anthropic used it in its February 2026 evaluation of dynamic filtering for web search. It presents agents with research queries that have many correct answers, all of which must be found via web search. The test is whether an agent can systematically plan and execute multi-step searches without missing any answers. Results are reported as an F1 score, which balances precision and recall. The score therefore captures two things together: the accuracy of the answers an agent returns and the completeness of its search. Amara's concerns about wrong entries and missing entries are both reflected in that one number.